# How to send a first request to the Claude API from TypeScript

These steps take a new developer from no account setup to a working call with the Anthropic TypeScript SDK.

**1. Get an API key.** Keys for the Claude API come from the Claude Console, which is at platform.claude.com. Do this first, because the key is needed before you can call the API.

**2. Check your credit.** A new account includes a small amount of free credit for testing the API. Once that is used, you add more credit in the same place, the Claude Console.

**3. Put the key in an environment file.** Save it in a file named `.env.local` so that it stays out of version control. Do not paste it into a source file. Hardcoded keys are how credentials end up leaked on GitHub.

**4. Install the SDK.**

```
npm install @anthropic-ai/sdk
```

**5. Create a client and send a message.** Import the `Anthropic` class from the package, construct a client with `new Anthropic()`, and call `messages.create` on it:

```typescript
import Anthropic from "@anthropic-ai/sdk";

const client = new Anthropic();

const msg = await client.messages.create({
  model: "claude-sonnet-5",
  max_tokens: 2048,
  messages: [{
    role: "user",
    content: "Hello, Claude",
  }],
});
```

This is the most basic form of the call. It asks the `claude-sonnet-5` model to answer one user message, "Hello, Claude", and limits the response to 2048 tokens. The result is stored in `msg`.